Trellis, a Claude marketplace plugin for trial court litigators, has an Analytics group of tools whose names start with `Analytics-`. `Analytics-get_judge_analytics` covers judges, and `Analytics-get_lawfirm_analytics` covers law firms. Verdict statistics have two tools: `Analytics-get_verdict_stats` for statistics overall and `Analytics-get_verdict_stats_by_attorney` for statistics by attorney. The group also holds its own instructions tool, `Analytics-get_server_instructions`.